# Worked example: Claude Code on Microsoft Foundry behind a corporate proxy

A company runs Claude Code through Microsoft Foundry, and its network policy sends all outbound traffic through a proxy server. Nobody has asked for team budgets or central usage tracking.

**Step 1: identify the right configuration.** The requirement calls for a corporate proxy, which routes Claude Code's traffic through an HTTP/HTTPS proxy. Organizations adopt one for security monitoring, compliance, or, as here, network policy enforcement. An LLM gateway is a different thing: a service between Claude Code and the cloud provider for authentication and routing. The company skips it for now and can add it later, because a proxy and a gateway work together.

**Step 2: set the proxy variable.** Claude Code reads `HTTPS_PROXY` or `HTTP_PROXY`. The address below is a placeholder.

```bash
export HTTPS_PROXY="https://proxy.example.com:8080"
```

**Step 3: pin the models.** On Microsoft Foundry, as on Amazon Bedrock, Google Cloud's Agent Platform, and Claude Platform on AWS, specific model versions should be pinned. Replace each placeholder with a version enabled in the account.

```bash
export ANTHROPIC_DEFAULT_FABLE_MODEL="<pinned-version>"
export ANTHROPIC_DEFAULT_OPUS_MODEL="<pinned-version>"
export ANTHROPIC_DEFAULT_SONNET_MODEL="<pinned-version>"
export ANTHROPIC_DEFAULT_HAIKU_MODEL="<pinned-version>"
```

Skipping this step leaves each model alias pointing at Claude Code's built-in default for the provider. That default may be behind the latest release, and the company's account may not have it enabled yet. With pins in place, the administrators decide when users switch to a new model.

**Step 4: verify.** Inside a Claude Code session, run:

```
/status
```

Check that the provider shown is the intended one, that the base URL is expected, and that the proxy matches the address from step 2.